A Messages API request survives a failed consultation with the advisor model. With the advisor tool, a beta Claude API feature in which the executor (the model doing the task) asks a higher-intelligence model for guidance, the executor is handed the error and keeps working with no further advice. Because the request itself succeeds, the failure shows up in the response content. Look at the `advisor_tool_result` block: its `content` takes the shape `{"type": "advisor_tool_result_error", "error_code": "..."}`, where the code names the cause, such as `overloaded`.